**Which clock decides whether a Safety Case response is on time?**

*Q: Write time or read time? Case closed on day 8, file went into the bucket on day 6.*

Write time. Enterprise Frontier Safeguards (beta) gives a team 7 calendar days to respond to a Safety Case, Anthropic's request to investigate a set of messages. A valid response file written to `review-responses/` inside those 7 days counts, even when Anthropic's scheduled check reads it after the limit has passed. Your day 6 file is on time, provided that it was valid.

Validity is the condition to watch, because only a valid file counts and Anthropic sends no word about an invalid one. Check the Safety Case file: `status.reason.type` set to `responded` confirms that Anthropic received the response.